**Does ZDR eligibility extend to advisor consultations?**

An organization operating under zero data retention (ZDR) can treat executor-to-advisor consultations on Claude Platform as eligible, with one qualification: Covered Models carry restrictions. Claude Opus 5.6 is one such model, needing 30-day retention unless the organization qualifies for ZDR use of it, whereas Claude Opus 5.5 isn't a Covered Model. The status "eligible, with restrictions on Covered Models" is that of the advisor tool, the beta feature in which a faster executor model is guided by a higher-intelligence advisor model.